The context window of the model bounds what on-demand compaction can accept. This Claude API beta feature (header `compact-2026-09-04`) works by receiving the conversation as it stands, along with `"compaction": {"type": "summarize"}`, and returning one summary block. Because the messages to be summarized travel in that request, they must still fit inside the window. An application should therefore trigger compaction while there is room left, before the history grows past what the model can take in.